**Q: I came across something called Botify MCP while browsing add-ons for Claude. What is it, and what does it give me?**

A: Botify MCP is a plugin listed in the Claude marketplace on claude.com. Its tagline is "AI search visibility, from insight to action", and its listing opens with the line "Botify brings your GEO and SEO data into Claude." In practice, the plugin makes the GEO and SEO data that you have in Botify available inside Claude. The listing describes two sides to this: looking at how AI products cite your brand and which pages AI bots reach, and then acting on what you find. The marketplace page has an "Add to Claude" link.